A surf-forecast app gives its agent one note per beach. The developer wrote a single `save_note` helper that always adds a note at the beach's path, expecting it to replace the old text when a sandbar shifts. The old description stays put.

Claude Managed Agents memory stores (beta) split these jobs between two calls. Create, `POST /v1/memory_stores/{memory_store_id}/memories`, puts a new memory at a `path` and does not overwrite. Update, `POST /v1/memory_stores/{memory_store_id}/memories/{memory_id}`, changes a memory that already exists and identifies it by ID. The helper should therefore hold on to each memory's ID. In Python:

```python
mem = client.beta.memory_stores.memories.create(
    store.id,
    path="/beaches/north_point.md",
    content="Sandbar breaks left at mid tide.",
)
client.beta.memory_stores.memories.update(
    mem.id,
    memory_store_id=store.id,
    content="Sandbar breaks right at mid tide.",
)
```